The cold-start-interview skill of the `product-legal` plugin in Anthropic's claude-for-legal repository tells Claude to pause for answers that need more than a quick tap. For a typed answer, Claude says "This one needs a typed answer — I'll wait" and does not queue the next question until the user responds. For uploads such as seed launch review docs, PRDs or links to the tracker, the user can paste the contents, share a file path or say "skip for now." A skip is flagged as a gap in the configuration.